A university library's identity server expects each token renewal request to say which service the token is for and which permissions it asks for. Hannah, the systems librarian connecting a catalog agent, needs somewhere to put those two values.

They belong in the `refresh` object of an `mcp_oauth` vault credential, the settings that let the Claude API renew an OAuth access token for an MCP (Model Context Protocol) server. On the beta endpoint `POST /v1/vaults/{vault_id}/credentials`, `refresh` accepts an optional `resource`, the OAuth resource indicator (up to 2047 characters), and an optional `scope`, the OAuth scope for the refresh request (up to 8192 characters). She nests this inside `auth`:

```json
"refresh": {
  "client_id": "CLIENT_ID",
  "refresh_token": "REFRESH_TOKEN",
  "token_endpoint": "https://id.example.com/token",
  "token_endpoint_auth": {"type": "none"},
  "resource": "https://catalog.example.com/mcp",
  "scope": "catalog.read"
}
```

The first four fields are required, while `resource` and `scope` can each be left out.